CONNECTORS.md, the connector guide for the product-management plugin in anthropics/knowledge-work-plugins, calls plugins "tool-agnostic". By that it means they describe workflows in terms of categories (project tracker, design, product analytics, etc.) rather than specific products. The `.mcp.json` file pre-configures specific MCP servers, but according to the guide any MCP server in the same category works.